A `user.message` is an event that a client sends into a Claude Managed Agents session, and the session's event stream can report it twice. The first appearance comes while the message is queued behind earlier events and has `processed_at: null`. The second comes after the agent has processed the message and has an ISO 8601 timestamp in `processed_at`. Both appearances are the same event rather than two messages, so a client reads them as a change of state from queued to processed.